The Pull Request Process for Anthropic's Computer Use Demo quickstart, in `anthropics/claude-quickstarts`, lists five steps. The contributor updates documentation as needed, adds tests for new functionality, and ensures that all checks pass. Those checks are the tests, Ruff linting, type checking and the pre-commit hooks. The contributor then requests review from the maintainers and addresses the review feedback.